Capturing a meeting's action items in a document, finding a meeting and publishing its recap, and converting Markdown notes are three sample uses for Zoom Docs creation with Claude. Two of them draw on meetings, a planning meeting and a product review, while the last works from notes already written. These uses appear as example prompts in "Create a Zoom Doc", an example within the zoom-mcp skill of the partner-built Zoom plugin in anthropics/knowledge-work-plugins.